**Suspended sandboxes pile up in my namespace. Can `cma-dispatcher` clean out the idle ones?**

Yes, with `-retention-days N`. `cma-dispatcher` (the process that provisions one Kubernetes Agent Sandbox pod per CMA session) stamps an `anthropic.com/last-active` annotation on each session's claim. When `-retention-days` is set, its periodic sweep deletes any suspended claim whose `anthropic.com/last-active` value is older than N days, in addition to the claims of sessions that the API reports terminated or not found. Passing `-retention-days 14`, for example, removes suspended claims idle for more than 14 days.

The rule applies to suspended claims only. It also needs a readable timestamp: a claim without a parsable `anthropic.com/last-active` annotation is never counted as old, so the retention rule will not remove it.